**Storing replies in a first multi-turn app**

*Beginner question! Building a chat loop in Python on Claude Fable 5.1. The response includes thinking blocks my users never see. What goes back into `messages`?*

All of it. Append the assistant turn exactly as the Claude API returned it, with the thinking blocks still in place. In the Anthropic Python SDK that looks like this:

```python
messages.append({"role": "assistant", "content": response.content})
```

After that, treat the history as append-only: new turns go on the end, and earlier turns are never edited between requests. The reason is the API's prefix check, which passes a thinking block only while the system prompt, tool list and all messages before it are unchanged.